**Q: Quick check: in the Zoom Video SDK for Linux, audio, video and share each have a separate settings helper apart from their main helper. Correct?**

Correct. The hierarchy map in the Zoom plugin's video-sdk skill, part of Anthropic's knowledge-work-plugins repository, shows three settings helpers grouped under the feature helpers of the `IZoomVideoSDK` root singleton. `getAudioSettingHelper` returns an `IZoomVideoSDKAudioSettingHelper`, `getVideoSettingHelper` returns an `IZoomVideoSDKVideoSettingHelper`, and `getShareSettingHelper` returns an `IZoomVideoSDKShareSettingHelper`. They are distinct types from `IZoomVideoSDKAudioHelper`, `IZoomVideoSDKVideoHelper` and `IZoomVideoSDKShareHelper`, which come from `getAudioHelper`, `getVideoHelper` and `getShareHelper`. Note the spelling: both the types and the getters use the singular "Setting", as in `getAudioSettingHelper`.